"Claude doesn't find files that SharePoint search finds" is the Claude help center entry for a specific problem with Claude's Microsoft 365 connector: SharePoint's own search locates a document, but Claude can't. If that describes your case, ask your Microsoft 365 administrator to consult the entry. SharePoint is available through the connector with a work or school account.